**Quick reference wanted: what Jackson annotations affect the schema that the Claude Java SDK generates for structured outputs?**

Four Jackson Databind annotations from `com.fasterxml.jackson.annotation` shape the JSON schema derived from your classes. Two add text, and two control which members are included.

- `@JsonClassDescription` adds a description to a class.
- `@JsonPropertyDescription` adds a description to a field or getter method.
- `@JsonIgnore` excludes a `public` field or getter.
- `@JsonProperty` includes a non-`public` field or getter.

```java
@JsonClassDescription("One recipe from a cookbook")
static class Recipe {
    @JsonPropertyDescription("Total cooking time in minutes")
    public int minutes;

    @JsonIgnore
    public String shelfCode;

    @JsonProperty
    String cuisine;
}
```

Here the schema contains `minutes` and `cuisine` but not `shelfCode`. Don't use `@JsonProperty(required = false)` to make a property optional, because the SDK ignores the `false` value.